**launch-design-process: creating the skill**

`launch-design-process` is an example name for a Claude skill, a written set of steps for Claude, built from a finished launch design. To create it, stay in the same chat where you made the design and ask Claude to create a skill from the process you followed. A message can begin, "Turn the process we followed for this design into a skill called launch-design-process." Claude can turn the conversation into a repeatable skill. When Claude finishes, save the skill.